**Q: Could you walk me through where everything goes on the first page of an initiation report made with Anthropic's initiating-coverage skill? I'm trying to picture the layout.**

The skill's report template, in the equity-research plugin of the anthropics/financial-services repository, calls the first page the Investment Update and arranges it from top to bottom. At top left sit a rating box, which holds the rating, prices and company size figures, and the details of the research analysts. At top right is Figure 1, a chart of the company's stock price performance.

The main content begins with a gray header bar that states the recommendation. After it come 3-4 detailed bullets marked with the ■ character. A financial and valuation metrics table fills the bottom of the page.